**Long coding sessions, context filling up. I want it shorter but need Claude's reasoning from the last couple of turns intact. Who should summarize?**

Let the Claude API do it. On a model with preserved thinking, such as Claude Fable 5.1, thinking in turns kept after a summary your code wrote fails the prefix check, which compares thinking blocks with the conversation behind them. A summary the API writes through compaction (beta header `compact-2026-09-04`, `compaction={"type": "summarize"}` in Python) is accepted as a replacement.

The kept thinking then stays valid under three conditions. Every compaction request since the thinking was produced runs on a model with preserved thinking. The kept turns directly follow the summarized messages and are sent unchanged. `system` and `tools` don't change, apart from an unreferenced tool marked `defer_loading: true`.